A café chain's marketing coordinator has QuickDesign linked to claude.ai and tells her boss that product videos will come straight from the chat window next week. She checks first whether that is actually possible.

It is not yet. The quickdesign skill's MCP reference says the Phase 2 paid-generation tools, such as `quickdesign_image_generate`, `_video_generate` and `_ad_creator_generate`, are deferred until the OAuth path is stable. Until then, anything that uses the user's credits stays CLI-only, meaning it runs through the locally installed `quickdesign` command rather than the MCP server at `https://app.quickdesign.io/api/mcp`. The skill also tells Claude not to promise these tools yet to users reaching QuickDesign over MCP on the web. The coordinator's videos would currently have to be generated with the QuickDesign CLI.